**AWS SigV4 authentication for List Events**

AWS SigV4 request signing is what authenticates the List Events curl request on Claude Platform on AWS; an Anthropic API key is not sent. List Events is the Claude Managed Agents beta endpoint that returns a session's events. The SigV4 service name is `aws-external-anthropic`, and the request supplies an access key pair and a session token:

```bash
--aws-sigv4 "aws:amz:$AWS_REGION:aws-external-anthropic" \
--user "$AWS_ACCESS_KEY_ID:$AWS_SECRET_ACCESS_KEY" \
-H "x-amz-security-token: $AWS_SESSION_TOKEN"
```